Creating, closing, and deleting surveys in a Claude Enterprise organization, and exporting their responses with every respondent's email, takes only a view-level admin permission wherever surveys are available. That grant also lets a member create, share, and delete smart reports if those are turned on, and it shows usage analytics, Claude Code analytics, and feature adoption metrics. The permission in question is Analytics set to "Can view" on a custom role. Despite the label it isn't read-only, and Analytics offers no "Can manage" level above it.